**The sample JSON I saw for a deployment run had both an `error` and a `session_id`. So a run can start a session and fail at the same time?**

No. That sample response uses placeholder values and fills in both fields, but a real run returned by `GET /v1/deployment_runs` (List Deployment Runs, a beta Managed Agents endpoint on the Claude API) has exactly one of them non-null. A successful run has `session_id` and a null `error`. A run whose session creation failed has `error` and a null `session_id`.

The `error` object holds a `type` that identifies the failure and a human-readable `message`:

```json
{
  "message": "message",
  "type": "environment_archived_error"
}
```

Here `environment_archived_error` means the deployment's environment was archived. Your code can branch on whichever field is non-null.